**Endpoints that get no TLS client certificate**

TLS client certificate support (mutual TLS) in Claude Desktop on 3P serves remote servers in `managedMcpServers`, and it leaves out two kinds of endpoint. Claude Desktop presents no certificate to an MCP server that only a plugin declares, or to an authorization server on another host. For either endpoint, put a gateway or reverse proxy that asks for no client certificate in front of it. Authenticate the connection to a plugin's server with headers or OAuth.